**Compose stops before the new release comes up**

The maintainer of a ferry company's schedule assistant tries to launch an upgrade and gets `required variable CMA_PG_USER is missing a value`.

For self-hosted Claude Managed Agents on Docker Compose, this means `.env` lacks the database and volume names, which `keep-names.sh` records. Typing in only that variable would start the stack with an empty database. Work in a terminal set up as for preparing the new release:

1. In the old Compose directory, run `docker compose up -d`, since the script reads the old containers.
2. Run the following, using the new Compose directory's full path:

```bash
sh "<new-directory>/keep-names.sh" && cp .env "<new-directory>/"
```

3. If the script failed or never ran originally, also run `cp compose.config.yaml "<new-directory>/"`.
4. Reapply the new release's edits to each overwritten file, including `.env`.
5. Continue from the old directory with the upgrade's "Start the new release" step, which stops the old stack first.